**When `enduser.sub` is omitted**

`enduser.sub` carries the identity provider's `sub` claim, called the subject, on Claude Desktop and Cowork telemetry sent through the Claude apps gateway. The gateway leaves it off when the subject is longer than 255 characters once percent-encoded. It also leaves it off when the subject contains a space, a character outside printable ASCII, or one of `,` `;` `=` `\` `"` `%`. The user's Desktop and Cowork telemetry keeps its other attributes.